**Bringing tickets, threads, and repositories together**

Elliot manages a four-person product team and still writes code. A typical bug starts as a Slack discussion, becomes a Linear issue, and ends in GitHub. To brief Claude, he copies pieces from all three into the prompt box by hand.

Claude Code Desktop, the Code tab of the Claude desktop app, can connect external tools like GitHub, Slack, and Linear, which brings his workflow together in the place where he already works with Claude. Those three are examples, and they happen to match his team's setup. Connected tools also pair with scheduled tasks, which run Claude automatically on a recurring basis: one example is a briefing that pulls from connected tools. To use the Code tab, Elliot needs a Pro, Max, Ultra, Team, or Enterprise subscription.